Following a retrieval tutorial on his laptop, Kwame reaches the keyword search code and finds that it has nothing to connect to at `http://localhost:9200`.

The Contextual BM25 code in the Claude Cookbook contextual retrieval guide (published September 13, 2024) needs Elasticsearch running locally. Contextual BM25 is keyword search over each chunk and its generated description. Docker is the easiest way to start the server:

```bash
docker run -d --name elasticsearch -p 9200:9200 -p 9300:9300 \
  -e "discovery.type=single-node" \
  -e "xpack.security.enabled=false" \
  elasticsearch:9.2.0
```

This is a local setup, and the `xpack.security.enabled=false` setting turns Elasticsearch security off. Three commands cover troubleshooting:

- `docker ps | grep elasticsearch` verifies that the container is running.
- `docker stop elasticsearch && docker rm elasticsearch` is the step to take if port 9200 is in use.
- `docker logs elasticsearch` shows the logs if issues occur.